**`client.organization().federation().rules()` in the Anthropic Rust SDK**

This accessor groups five methods for an organization's federation rules. Each method takes its own params type.

| Method | Request | Awaited type |
| --- | --- | --- |
| `create(RuleCreateParams)` | `POST /v1/organizations/federation_rules` | `FederationRule` |
| `retrieve(RuleRetrieveParams)` | `GET /v1/organizations/federation_rules/{federation_rule_id}` | `FederationRule` |
| `update(RuleUpdateParams)` | `POST /v1/organizations/federation_rules/{federation_rule_id}` | `FederationRule` |
| `list(RuleListParams)` | `GET /v1/organizations/federation_rules` | `Page<FederationRule>` |
| `archive(RuleArchiveParams)` | `POST /v1/organizations/federation_rules/{federation_rule_id}/archive` | `FederationRule` |

Only `list` yields a page of rules; the remaining four calls each yield one `FederationRule`.

```rust
// params: RuleCreateParams; awaiting returns FederationRule
client.organization().federation().rules().create(params).await
```